On GitHub's token-creation screen, a developer at a sheet-music store is deciding which permissions to grant. One agent will only answer questions about the checkout code this month, and next month it should start submitting fixes.

In Claude Managed Agents, a `github_repository` resource requires an `authorization_token`, which is a GitHub Personal Access Token (PAT) with access to the repository. For a fine-grained PAT, the permission level decides what is possible:

- `Contents: Read` permits cloning only.
- `Contents: Read and write` is needed to push changes and create pull requests.

The question-answering phase works with `Contents: Read`. When the agent starts submitting fixes, the store needs a token with `Contents: Read and write`. Generating pull requests additionally requires GitHub MCP server access, since the mounted repository provides filesystem and git access only.